An agent loop receives Claude's response containing a tool call, edits the thinking portions of that assistant message while rebuilding the history, and sends the next request. The Claude API refuses that request. Changing the assistant's thinking blocks before returning them produces a 400 response of type `invalid_request_error`, and its message contains `` `thinking` or `redacted_thinking` blocks in the latest assistant message cannot be modified ``. Seeing that text after a tool call means the application changed those blocks.